Mondays used to start badly for Esteban, an analytics developer who uses Claude Code through Vertex AI. His Google Cloud sign-in would lapse over the weekend, and Claude Code would keep retrying for minutes before failing. He also found messages from his other sessions easy to overlook, since each arrived as a collapsed line.

Claude Code 2.1.228 improved both areas. Expired or missing Google Cloud credentials now fail within seconds instead of retrying for minutes. Esteban still needs valid credentials, but the failure comes quickly.

Cross-session messages, which one Claude Code session sends to another, now display their sender and body inline instead of as a collapsed line. In the same release, messages to Remote Control sessions on other machines began showing the user's Remote Control session name as the sender.